**`/rc:create-app`**

`/rc:create-app` is one of the slash commands in the RevenueCat plugin for Claude Code. It walks the user through setting up an iOS or Android app in their RevenueCat in-app purchase backend, including store credentials and SDK code snippets. The example below sets up an iOS app, with `com.myapp.bundle` standing in as a placeholder bundle ID:

```
/rc:create-app ios com.myapp.bundle
```